**What's a "limit reset" on Claude Pro good for?**

*I heard the term from another subscriber. I'm out of usage right now, so would it help me?*

If you have one, yes. A limit reset lets a Claude Pro plan subscriber reset the five-hour session limit or the weekly usage limits back to full. The condition matters: this works only if you have a limit reset to use. Without one, your weekly allowance still returns at the fixed weekly time assigned to your account, shown in Settings > Usage. Pro subscribers can also enable usage credits to keep working beyond the plan's included limits.